**Which requests come from the window itself?**

Marek, a network engineer at a publishing house, is sorting proxy log entries after a Claude Desktop on 3P (third-party) pilot. He wants to know which requests follow the desktop window's proxy rules and which come from somewhere else.

Claude Desktop on 3P calls the window "the app." The app's own traffic includes:

- sign-in
- the connection test
- Web Fetch in the Claude tab
- remote managed MCP servers
- sync of the plugin marketplaces that the organization configures

With no proxy-related configuration, the app follows the operating system's proxy settings, so Marek checks those settings when a marketplace won't sync or sign-in stalls. Inference requests are a different matter: they come from the agent, the Claude Code engine that the app runs for every session. Commands such as `curl` in a task run in the sandboxed shell. These three parts do not all resolve the proxy the same way.